Once a Claude Code plugin's `hooks/hooks.json` uses LLM-evaluated prompt hooks, the old hook scripts can be either archived or deleted. In one worked case, `validate-bash.sh`, `validate-write.sh` and `check-tests.sh` start out directly under `scripts/` and finish under `scripts/archive/`. That case is `my-plugin`, the sample in the Complete Migration Example of "Migrating from Basic to Advanced Hooks", from the hook-development skill in the plugin-dev toolkit (anthropics/claude-plugins-official).